**Grouping by `anthropic.session.id`**

`anthropic.session.id` ties together the OpenTelemetry spans of one Claude Managed Agents session. Use it as a grouping key across traces rather than within one, because a session isn't confined to a single trace. Sending a later request from a new root trace, for example, places that request's spans in a different trace. The grouping also spans threads: a session with multiagent orchestration turned on can have several, and this attribute gathers all of them.